In the Java SDK, `GoogleCloudBackend.fromEnv()` reads two kinds of configuration for Claude Models on Google Cloud (Anthropic managed). One is Application Default Credentials, Google's mechanism for finding an access token source. The other is the set of environment variables for the client's settings: `ANTHROPIC_GOOGLE_CLOUD_PROJECT` (then `GOOGLE_CLOUD_PROJECT`) for the project, `ANTHROPIC_GOOGLE_CLOUD_WORKSPACE_ID` for the workspace ID, `ANTHROPIC_GOOGLE_CLOUD_LOCATION` for the location, and `ANTHROPIC_GOOGLE_CLOUD_BASE_URL` for the base URL.